A buyer at a customer company has not replied to two clarifying questions, and the plant's inside sales rep wonders whether a price can go out before the replies arrive and how the gaps will show.

In the intake form contract of the claude-for-manufacturing plugin, a recommendation scored while questions remain open is marked `recommendation_provisional: true`, with `would_change_recommendation` naming the answers that would move it. When the `quote-build` skill sees that flag, it quotes if the estimator says to and records on the quote which answers were still outstanding, because they are the assumptions the price rests on. The contract's worked example shows the pair of fields:

```yaml
recommendation: bid
recommendation_provisional: true
would_change_recommendation:
  - question: "Is the material 4130 or 4140?"
    line: 1
```